**Adding an MCP server to a conversation in progress**

Sometimes a conversation on the Claude Messages API is already under way when the application needs another remote Model Context Protocol (MCP) server. The beta MCP connector allows adding one at that point, given two beta headers. The first is a connector version that supports pinning a server's tool list: `mcp-client-2026-11-21` or `mcp-client-2026-09-15`, and only one of them. The second, sent alongside it, is `inline-tools-2026-09-15`.